Occupancy summaries for a parking-garage operator are tiny, a few lines every hour. So the finance team is puzzled that the storage bill for the company's Kubernetes cluster climbs each day.

The growth comes from leftover sessions. A scheduled deployment on a self-hosted Claude Managed Agents server opens a new session for every run, and the server doesn't archive those sessions when the runs finish. On Kubernetes, each of them holds on to a volume of 10 GiB unless `sandbox.workspace.size` has been changed. Twenty-four runs a day at 10 GiB adds 240 GiB daily, and the space stays in use until the sessions' volumes are freed.

The operator has two levers: free the volumes of finished sessions as routine cleanup, and change `sandbox.workspace.size` if 10 GiB is more than the occupancy agent needs.